Every Sunday night, an events coordinator builds a slide deck for the sales meeting, and she has just been assigned two more teams. She wonders whether the habit will scale. Adam Ward, a field marketer at Anthropic, described the same routine in an article published August 24, 2026. His first solution for keeping sales informed was a 15-minute Monday morning stand-up. He spent Sunday evenings collating updates from across the business into slides, presented them live, and shared the deck in Slack. Ward said the routine couldn't keep up as the team grew and he began supporting multiple sales teams. He also said the updates became less useful, because he no longer had time to pick out the opportunities right for each team. He replaced the slides with a weekly digest built with Claude Code and tailored to each rep's accounts.